**Anatomy of `https://docs.abc123.tunnel.anthropic.com/mcp`**

`https://docs.abc123.tunnel.anthropic.com/mcp` is an example of a custom connector URL for an MCP server behind a Claude Enterprise tunnel. It has three parts:

- `docs` is the route name.
- `abc123.tunnel.anthropic.com` is the tunnel domain, shown on the tunnel's page.
- `/mcp` is the server's path.

One custom connector is needed for each MCP server that the tunnel serves.